**Nesting-decision quick reference (instrument-data-to-allotrope skill)**

The nesting-decision quick reference is a short decision tree in the Field Classification Guide of the instrument-data-to-allotrope skill, part of the bio-research plugin in the GitHub repository anthropics/knowledge-work-plugins. It helps place a field of instrument data within the Allotrope Simple Model (ASM), the nested document structure into which the skill maps raw instrument output. The tree opens with the prompt "Is this field about..." and offers four branches: the sample being measured, instrument settings, a measurement value, or a transfer operation type. Each branch says where the field belongs or, for transfer type, what to do instead.